**My cost spreadsheet uses 10% of input price for all Claude cache reads. Still right?**

Only for some models. With prompt caching, a cache read costs a share of the model's base input price, and that share varies:

- **2.5%** on Claude Fable 5.2, Claude Mythos 5.2, Claude Fable 5.1 and Claude Mythos 5.1.
- **5%** on Claude Opus 5.6, Claude Opus 5.5, Claude Sonnet 5.6 and Claude Sonnet 5.5.
- **10%** as the general rate otherwise.

Take Claude Sonnet 5.5. Its base input price is $2 per million tokens, so a cache read at 5% is $0.10 per million. A flat 10% assumption would have you estimating $0.20, double the actual price. Give your spreadsheet a cache read rate per model.